**Is `--workspace-id` the right flag for `ant` on Google Cloud?**

*I need to pick my workspace for Claude Models on Google Cloud (Anthropic managed). `--workspace-id` seems like the obvious choice, right?*

That flag is the wrong one here. Leave both `--workspace-id` and `ANTHROPIC_WORKSPACE_ID` unset, because the `ant` CLI still sends that value as an `anthropic-workspace-id` header. Requests to Claude Models on Google Cloud (Anthropic managed) must not carry that header, since the workspace ID is part of the URL.

Set the workspace with the `--google-cloud-workspace-id` flag or with `ANTHROPIC_GOOGLE_CLOUD_WORKSPACE_ID`. Replace `your-workspace-id` below with your own ID:

```bash
unset ANTHROPIC_WORKSPACE_ID
export ANTHROPIC_GOOGLE_CLOUD_WORKSPACE_ID=your-workspace-id
```